**I'm writing my first MCP client. When I cancel something, do I make up a fresh ID for the cancellation, the way I do for each new request?**

No. In the Model Context Protocol (MCP) spec 2026-07-28, the `requestId` parameter of `notifications/cancelled` is the ID of the request you want to cancel, so you reuse an existing value. The spec states this as a hard requirement: the ID MUST correspond to a request that the client previously issued. If your client earlier sent a request whose `id` was `"123"`, it cancels that request like this:

```json
{
  "jsonrpc": "2.0",
  "method": "notifications/cancelled",
  "params": { "requestId": "123" }
}
```

A newly invented value would match no earlier client request and would break that rule.